**Create Invite (Claude API)**

Create Invite is the operation in the Claude API's organization Invites resource that invites a user to join the organization by email. It is called with the POST method on the invites collection path, which contains no invite ID. The same path called with GET is a different operation, List Invites.

```
POST /v1/organizations/invites
```